**A glibc Linux machine ended up with the musl build of Claude Code**

Suppose a Linux system's C library is glibc, yet the Claude Code installer delivered the binary built for musl. Removing the installation and installing again is the first fix. File an issue at github.com/anthropics/claude-code/issues as well, attaching what `ldd --version` and `ls /lib/libc.musl*` print. Anyone who prefers to fetch the right binary by hand can do so using the release manifest, found at `https://downloads.claude.ai/claude-code-releases/{VERSION}/manifest.json`.